# Passing and publishing in Anthropic's plugin directory

Anthropic's directory treats checking a plugin version and publishing it as separate events. A version can pass every check and still be unavailable to users, because it becomes live only when it is published. For the first passing version, the developer starts that step by selecting **Publish** on the plugin's page in the developer portal at claude.ai/directory/manage. The GitHub repository has to be public by then.

What follows depends on a publish setting that Anthropic applies to the plugin. The setting is displayed in the **Auto-publish** row of the **Overview** tab, and the possible values include these two:

* **The reviewer publishes only the first version.** The developer selects **Publish**, and a reviewer then publishes the version.
* **You publish the first version.** The developer selects **Publish**, and the version goes live.

The two settings differ only for the first release. Under either one, later versions that pass go live by themselves, with two exceptions: auto-publish is turned off, or the plugin is waiting for a reviewer.

Auto-publish is the part that the developer controls, and its toggle has two names. During submission it is **Auto-publish passing versions**, on the **Review and submit** step. Afterward it is **Publish new versions automatically**, on the **Settings** tab. Anthropic can change a plugin's publish setting, so a developer who doesn't want later versions going live unattended should switch auto-publish off.

A new version that stalls doesn't take the listing down. The last published version keeps being served while a newer one fails its checks or is held for a reviewer. One failure carries forward: after the security scan fails a new version, later versions wait as well, until an Anthropic reviewer clears the plugin.